Someone evaluating a drug, a biological target or a clinical pipeline inside Claude can reach DrugBank's Biopharma OS data through a marketplace plugin. Its Claude marketplace listing promises "decision-ready biopharma intelligence for drug, target, and pipeline evaluation" and says it lets users make faster, defensible calls without leaving Claude. The plugin that carries Biopharma OS into Claude is called DrugBank.